Symbolic links, Git submodules, and Git LFS pointer files can't stand in for content that a plugin loads when it is submitted to the Claude plugin directory. Everything the plugin loads has to be committed as regular files and folders. Validation in the developer portal treats such an entry according to its location. Where the plugin loads the entry, the result blocks submission. Elsewhere, the result is a warning, which lets the developer submit without fixing it.